Net income (loss) is the final main line, and the path to it begins with three revenue lines (product, service, other) that add up to total revenue. Between them, in order, sit cost of revenue, gross profit, operating expenses and their total, operating income (loss), other income (expense), income before taxes, and income tax expense. This sequence is the income statement layout specified by `financial-statements`, a skill in the finance plugin of Anthropic's `knowledge-work-plugins` GitHub repository.